Suppose a script fetches claude.ai projects through Anthropic's Compliance API without trouble, then receives a 403 `permission_error` when it tries to remove one. The likely cause is that permissions for claude.ai chats, files, and projects are divided by action. Fetching that content takes a Compliance Access Key, the key type made on the API settings page in claude.ai, holding `read:compliance_user_data`. Removing it is governed by a second scope, `delete:compliance_user_data`. The **Scopes** column in that page's **Keys** section shows which of the two a key holds.